Three weeks between finding a solicitation and its due date leave less than three weeks for drafting. Signatures have to be routed, a partner has to supply a letter of support, and somebody has to locate a copy of the audit. To see how much writing time is really left, a bidder starts at the deadline and works back through those tasks. That backward count is recommended by the go/no-go reference of the grant-rfp-writer skill in Anthropic's Small Business plugin.